# Keyword rules or Claude? Choosing how an email-agent listener sorts mail

A listener in the email-agent demo of Anthropic's claude-agent-sdk-demos repository is a TypeScript script that reacts to an event such as `email_received`. Its handler can judge an email with string checks or ask Claude. The demo's examples show both approaches.

**Choose string checks when the signal is visible in the sender or subject.** The `auto_archive_newsletters` listener lowercases both fields and calls an email a newsletter if the sender includes "newsletter", "noreply" or "no-reply", or the subject includes "unsubscribe". Any other email makes the handler return early.

The `daily_summary` listener also relies on plain filters, applied to a list of unread mail. Urgent means a lowercased subject with "urgent" or "asap", or a sender containing "boss@company.com". Newsletters are senders containing "newsletter" or "noreply", or subjects containing "unsubscribe". A third filter keeps emails whose `hasAttachments` is true, and the regular count is the unread total minus urgent minus newsletters.

**Choose Claude when the category depends on what the message says.** The `smart_classifier` listener ("AI Email Classifier", in `smart-classifier.ts`) handles `email_received` by sending Claude the sender, the subject and the first 500 characters of the body. It uses `context.callAgent`, which takes a prompt, a JSON Schema of `type: "object"` with `properties` and `required`, and a model name. A TypeScript interface matching the schema serves as the type parameter. This shortened version asks for one field:

```typescript
interface Result {
  priority: "high" | "normal" | "low";
}

const result = await context.callAgent<Result>({
  prompt: `Classify this email:

From: ${email.from}
Subject: ${email.subject}
Body: ${email.body.substring(0, 500)}`,
  schema: {
    type: "object",
    properties: {
      priority: { type: "string", enum: ["high", "normal", "low"] }
    },
    required: ["priority"]
  },
  model: "haiku"
});
```

The `smart_classifier` example passes `"haiku"` for fast classification.